**GitHub PAT authentication for the MCP Registry: permission scope**

GitHub PAT authentication logs a workflow in to the MCP Registry (currently in preview) with a GitHub Personal Access Token stored as `MCP_GITHUB_TOKEN`. The registry uses the token for one check: reading your role in the organization to confirm you are an Owner before it grants that organization's namespace. Give the token the minimum needed for this check and no repository scopes, because the registry never reads or writes your code.